A revenue manager asks her developer for a weekly dashboard of open sales opportunities tracked in Zoom, with the recent history of each. The dashboard only displays data, so the developer wants a permission that does nothing more.

In the classic OAuth scope list shipped with the Zoom plugin for Claude (anthropics/knowledge-work-plugins), the match is `iq_deal:read` or `iq_deal:read:admin`. A scope is a named permission an app requests, and both of these are described as "Retrieve ZoomIQ Deal information with activity". They cover three Zoom IQ APIs: List deals, Get deal information, and Get deal activities, plus a [Deprecated] version of each.

The dashboard can use List deals for the overview, Get deal information for one deal's details, and Get deal activities for its history. Neither scope lists any API that changes a deal.